**Decision guide: getting a GPU for Claude Science**

Anthropic's cloud, the default place where Claude Science runs code, offers no GPUs. The route to one depends on your hardware.

**You want a GPU in the cloud.** Add the Modal plugin from the Claude Directory (claude.ai/directory/modal). Usage is charged to your Modal workspace. On Team and Enterprise plans, an Owner has to add the plugin first.

**You have a Linux computer with an NVIDIA GPU.** Connect it with remote control, a method that has you run one command on the machine, and answer yes when setup asks about an NVIDIA GPU. Code then runs in a sandbox, which limits the files and sites it can reach, rather than in a virtual machine. This connection also lets code use every core, all memory, and large files in your folders.

**You have an Apple silicon Mac.** Remote control works here as well, but the Mac's GPU needs extra setup.

**You have a Windows PC with an NVIDIA GPU.** One option is connecting to WSL (Windows Subsystem for Linux), which also suits large files and large jobs. The other is running code directly on the PC, which adds your Windows software and all your cores. Your files are then less protected than in the virtual machine: malicious code could reach them, and code can permanently delete files in folders you add. Direct mode needs Claude desktop app 19.28495 or later, Windows 11 24H2 or later with the November 2026 update, and an Owner's permission on Team and Enterprise plans. Arm PCs need the app's Arm version, 19.39161 or later, and Windows 11 26H1 isn't supported on them yet.

**You have a server, lab machine or cluster.** NVIDIA GPUs work there, and Apple silicon GPUs work with extra setup.